The Steadybit plugin in the Claude marketplace includes two components. One is named get-started, and it helps a user begin with Steadybit. The other is named steadybit, in lowercase, and it uses the Steadybit MCP server for tasks such as assessing service reliability and running chaos experiments. Both appear under "What's included" on the plugin's listing.